**Scoping note: how much frontend work does artifact display need?**

The question came up while planning an eval for a Claude app that will be tuned with `/claude-api hillclimb`, the Claude API loop of running an eval, changing the app and rerunning. The effort falls into three tiers.

**Tier 0: fill the existing slots.** Most flows stop here. The full report viewer ships with places for input artifacts, output artifacts and rich content inside response text, all shown in its Transcripts tab. The eval runner populates them with data and contains no display logic. Six attachment kinds are shown in place, and each has a Hide/Show toggle:

| `kind` | Presentation |
|---|---|
| `image`, `svg` | inline |
| `html` | sandboxed, scrollable iframe |
| `pdf` | the browser's native viewer |
| `json`, `text` | a `<pre>` element |

**Tier 1: accept opening files by hand.** A team that builds the lite report has no frontend to configure, and also no rendering. Input attachments, output attachments and fenced rich-content blocks are all left undrawn. The lite report links every trace file, and the user and the analyzer (which reads transcripts to propose changes) open each attachment from the path in its `ref` field.

**Tier 2: extend the viewer.** If the flow needs a display that the prebuilt viewer lacks, the work is to edit the `ArtifactView` component in `report/frontend/atoms.jsx` and then rebuild with `frontend/scripts/build.sh`. One dependency belongs in the estimate: those frontend sources are not extracted with the claude-api skill.